A wedding-planning assistant keeps one running conversation per couple, with venue notes, guest lists and menus all cached. When a Claude model refuses a request, the app resends it to a second model, and the invoice shows the whole thread being cached a second time.

Fallback credit, a beta feature of the Messages API on Claude Platform, addresses this double charge. A refused response returns a token in `stop_details.fallback_credit_token`. The app passes that value back in the retry's `fallback_credit_token` parameter, and the retry is billed as though the second model had held the conversation from the beginning.

Send the `fallback-credit-2026-07-01` beta on both the first request and the retry. The retry must be the same request, sent to a permitted fallback model within 5 minutes. Some refusals carry no token, so the code should allow for its absence.